An analytics agent can choose the right field and use it appropriately while the data in that field is wrong. Anthropic's data team raised this possibility in its June 2026 write-up on self-service analytics with Claude. Its answer is to confirm that any referenced field is current, that it is complete, and that it has no anomalies. Adding these basic data quality checks is, in the team's words, "generally good hygiene."